**Q: To check EFS eligibility, do I upload my customer names to Anthropic and get back a yes or no?**

Nothing gets uploaded for this check. The eligibility check for Enterprise Frontier Safeguards (EFS) runs on your own systems, where you match each customer against Anthropic's eligibility list. It sends Anthropic neither your customer list nor the name of any customer.

You can do the matching in either of two ways. One is to run the matching script that your Anthropic account team provides. The other is to take the rules in the script's instructions and apply them with your own tools, so running the script itself is optional as long as you follow its rules.